To translate one Slack channel ID into its Claude Tag record, a recruiting platform's internal portal downloads every channel in the workspace and filters locally.

A direct lookup exists in the Claude Tag API, a beta for Claude Enterprise organizations. When `slack_channel_id` is added to the request that lists channels, the request finds that single channel and does no paging. In the Python SDK:

```python
import anthropic

client = anthropic.Anthropic()

channels = client.beta.organization.claude_tag.slack_channels.list(
    slack_workspace_id="T01ABCD2EFG",
    slack_channel_id="C07WXYZ8HJK",
)

for channel in channels:
    print(channel.id)
```

As query parameters, both values are Slack's own IDs, and passing a `slch_` ID there returns `400`. In lookup mode the API disregards a cursor and any valid `limit`, and the response carries no cursor, so the portal has no follow-up page to request.